Claude Code's auto mode, which screens tool calls with a classifier in place of permission prompts, went through several months of testing before Anthropic made it the default. The question was whether it was as safe as or safer than an average user clicking through prompts. Anthropic ran internal red-teaming, third-party red-teaming and prompt-injection evaluations, a controlled study with 1,053 paid testers, and analysis of real production sessions. In its August 7, 2026 article, Anthropic reported that auto mode matched or outperformed manual review on every measure it tested.